Real traffic should wait for one last check when a Claude Platform application uses a single user profile for Enterprise Frontier Safeguards (EFS). The order is approval of the profile first, test requests next, and live requests last. What you look for after the test requests is new objects arriving in the bucket that you hold. This check is the verification step of the whole-application path.